A restaurant staff-scheduling app builds weekly rosters with Claude Sonnet 5.6, chosen as the best combination of speed and intelligence. To save tokens the developer picked the leanest setting, and now some rosters double-book a cook. His instinct is to jump straight to the top setting.

The control here is the effort parameter, `output_config.effort` in the Messages API. Claude Sonnet 5.6 supports all five levels: `low`, `medium`, `high`, `xhigh` and `max`. At `low` it uses fewer tokens but checks its work less.

The recommended start is the default, `medium`, set explicitly. In Python that means `model="claude-sonnet-5-6"` with `output_config={"effort": "medium"}`. Other levels should then be tested on the app's own rosters. If `medium` isn't enough, try `high` and `xhigh` before `max`, because `max` on Claude Sonnet 5.6 can use many more tokens for no gain.